Some teams want a coding agent to deliver what was requested and leave out the tests, documentation, and supporting files that Claude Sonnet 5.5 tends to add. Fewer such additions and smaller changes overall are the result, at `xhigh` and `max` effort, of placing this instruction in the system prompt:

```text
When the work the user asked for is done and checked, stop and report. Don't add features, tests, files, docs, or refactors that weren't asked for. If you think one would help, mention it at the end instead of doing it.
```